On his first week with a team that builds Linux session bots, Kwame is handed three tickets: make the bot post a message, make it capture other people's video, and make it play audio that the team's code generates. He keeps guessing which object to start from.

The Zoom plugin's singleton-hierarchy guide for the Zoom Video SDK for Linux, in anthropics/knowledge-work-plugins, sorts such needs into three navigation patterns. When you want to do something yourself, find the helper that controls that feature, such as `getChatHelper()->sendChatToAll()` for his message. When you want to receive something from others, subscribe to user pipes or implement delegate callbacks, such as `user->GetVideoPipe()->subscribe()` for their video. When you want to inject custom data, set virtual devices in the session context before joining, such as `session_context.virtualAudioMic = new MyMic()` for the generated audio. Kwame's three tickets fall one under each pattern.